Asked to explain why her company's AI plans have stalled, a head of data at a therapeutics firm sees two obstacles. Information sits in separate places for each stage of the work, and the researchers doubt that AI is careful enough for their science. She wonders whether these are local failings.

Both appear as industry-wide reasons for the AI readiness gap in Anthropic's Enterprise AI Transformation Guide for Life Sciences. The readiness gap is the distance between companies' plans to deploy AI and how prepared they feel. The guide says data is fragmented across discovery, development, and regulatory functions. It also says scientists "rightly question whether AI can meet the rigor their work requires," treating the doubt as legitimate.

In her write-up she can cite both as Anthropic's explanation, next to the other reasons it gives: high stakes and frameworks that demand rigorous compliance.